Almost 80% of tasks within customer support and operations functions can be automated on one Claude-based platform for financial institutions, according to an Anthropic case study, which framed the figure as the flexibility that Claude provided. The case study also described the product as an AI Agent platform safe and compliant to work in regulated banks. The company behind it is Gradient Labs.